Soledad recently became a maintainer of the Claude Agent SDK for Python. A fix was merged this morning, and she keeps refreshing the package index, expecting a new release to appear. When nothing shows up, she wonders whether she is supposed to upload files from her laptop.

Releases of the `claude-agent-sdk` package reach PyPI, the Python package index, through a GitHub Actions workflow defined in `.github/workflows/publish.yml`. To create a new release, a maintainer triggers that workflow manually from the Actions tab of the anthropics/claude-agent-sdk-python repository. Soledad opens the tab, starts the workflow and fills in its two inputs: `version` for the package version to publish and `claude_code_version` for the Claude Code CLI version to bundle. The workflow then handles the publishing to PyPI.